**Q: Total beginner here. I just connected NetSuite and have no idea what to ask Claude first. Is there something in NetSuite SuiteSkills for people like me?**

There is: `netsuite-suiteskills-onboarding`. This skill, included in the NetSuite SuiteSkills plugin in the Claude marketplace, is used for orientation to SuiteSkills or to a connected NetSuite. Its description names the situations it is meant for: a user asks to get started, asks "what can I do," says they just connected, asks which skills are available, or asks where to start. Saying "I just connected" or asking where to start matches those cases directly, so a newcomer doesn't need a specific finance, sales or inventory task in mind.